**A script's connection closes after 30 seconds without a full line**

A script that connects early, then spends time preparing its message for a Claude Code session, can be disconnected if 30 seconds pass with no complete line sent. The fix is to prepare the data first and connect afterward. This behavior belongs to the cross-session messaging inbox socket and was introduced in Claude Code 2.1.243 (August 25, 2026).